**I spend most of my week on deals, and I'm curious whether the S&P Global data plugin for Claude has anything on mergers or the advisors involved. Does it?**

It does. S&P - Deterministic Retrieval lists three merger and transaction tools: `get_mergers_from_identifiers`, `get_merger_info_from_transaction_id` and `get_advisors_for_company_in_transactions`. Only the first uses the `_from_identifiers` ending common to most of the plugin's 22 tools. The second name refers to a transaction ID, and the third refers to advisors for a company in transactions. Kensho builds the plugin, which is listed in the Claude marketplace.